# Questions and Answers: Analyzing Customer Segments and Reporting the Result

These answers reflect the `statistical-analysis` skill in Anthropic's Data Analyst plugin (anthropics/knowledge-work-plugins), which gives Claude its guidance on statistical methods.

**Which test compares several segments?**
ANOVA is the recommendation for the means of three or more groups, whether segments or variants. Two groups with non-normal data, such as skewed metrics or ordinal data, call for the Mann-Whitney U test. An association between two categorical variables is examined with the chi-squared test.

**The overall number improved. Why look at segments at all?**
Simpson's Paradox is the reason: segmenting data can reverse a trend seen in the aggregate. Total conversion may climb while every segment's conversion drops, if the mix has shifted toward a segment that converts at a higher rate. Claude is told always to verify that a conclusion holds across key segments.

**Can the dataset itself mislead?**
Yes, through survivorship bias. Only entities that "survived" to be in the data are available for analysis, so looking at active users ignores churned ones and looking at successful companies ignores failed ones. The skill has Claude always ask who is missing and whether adding them would alter the conclusion.

**What if outlier records were left out?**
The report says so. The skill's model sentence names the number of excluded records, their share of the data, the cutoff and what they represent: "We excluded 47 records (0.3%) with transaction amounts >$50K, which represent bulk enterprise orders analyzed separately."

**What accompanies a test result?**
Three things are always reported. Effect size states how large the difference is. The confidence interval gives the range of plausible true effects. Business impact translates the finding into revenue, users or other business terms.